Did the summary use unsuitable legal terms? Did it misread the context of the document? Is a critical legal detail absent? A "yes" to any of these questions about a Claude-generated summary marks a case worth saving. Collecting such cases is the "identify errors" step, the starting point for fine-tuning, in which Claude is retrained on a custom dataset of your own. Only Amazon Bedrock offers fine-tuning of Claude at present.